Oluwaseun manages collaboration tools at a law firm and is deciding whether Claude in Word should know each user's Microsoft identity. He wants to avoid extra sign-in prompts if they serve no purpose.

The deciding key in the Claude Office add-in manifest is `entra_sso=1`, which makes the add-in acquire an Entra ID token at startup. Three things use that token: Bedrock takes it as the STS web identity, a bootstrap endpoint takes it as Bearer auth, and per-user attributes ride inside it as `extn.*` claims.

Admin consent is a prerequisite. Without it, every user meets a Microsoft consent dialog on first open, so `/claude-for-msft-365-install:consent` should be run first. Setups that do not need Entra, such as static gateway config or Vertex with Google OAuth, leave the key off. The firm uses a static gateway config, so Oluwaseun omits it and his users see no Microsoft prompt.